Linked billing (beta) makes Anthropic, not the third-party app, the party that bills a Claude Console organization for Claude usage in that app. Four sources can pay for linked usage: credit the organization has purchased (its prepaid balance), its invoice if it is billed monthly, billing corrections from Anthropic, and credits written into its agreement. Some promotional credits can't be used. Any subscription the app charges is billed separately by the app.